**Question:** How can I find out which permission a Claude admin endpoint wants when my key gets rejected? Trial and error seems painful.

**Answer:** Read the error message. When an Admin API key lacks a scope that an endpoint needs, the call fails with `403 Forbidden`, and the message names the scopes that the endpoint accepts. Log the message along with the status code so that you can see them.

Compare those scopes with the ones on your key. An Enterprise Admin API key, the kind used in Claude Enterprise organizations, reaches only what its scopes allow and can't gain a scope after creation. Create a new key that includes the missing scope, switch your program to it, confirm that its calls succeed, and delete the old key.